**I heard the Claude Managed Agents Helm chart pre-starts pods for new sessions, but I see none on GKE. Did I misconfigure it?**

Probably not, because Google Kubernetes Engine (GKE) is the exception. The feature you heard about is the warm pool of the `cma-sandboxes` chart: pods kept ready so that new sessions have one waiting. Its size comes from `sandbox.warmPoolSize`, which defaults to two pods. That behavior applies on Amazon EKS and other clusters, and the chart doesn't keep those two ready pods on GKE. Managed Agents, which this chart serves, is in beta.